A print-on-demand shop keeps all of its deployment steps in one in-house automation tool. Its developer would like that tool to handle the signing certificate for the shop's link to Claude, and he wonders what the official installer talks to.

On an MCP tunnel in Claude Enterprise, the tunnel stack's setup component registers its certificate authority (CA) through Anthropic's tunnel certificate API. The API is in beta, and his own code can call it too. When the code uses a setup token, the header below is required:

```http
anthropic-beta: mcp-tunnels-2026-06-22
```

The setup token is the credential that permits adding, viewing, and revoking the tunnel's CAs. An Owner or Primary Owner creates it in claude.ai for one tunnel, with a lifetime of 1 or 7 days, so the automation has to run within that window.